`com.anthropic.models.beta.agents` is the Anthropic Java SDK package that contains both classes used for MCP integration in Claude Managed Agents (beta). `BetaManagedAgentsUrlMcpServerParams` describes a server through the builder fields `name` and `url`. `BetaManagedAgentsMcpToolsetParams` describes the toolset of a declared server through the builder field `mcpServerName`. A source file that builds an MCP-enabled agent imports the two like this:

```java
import com.anthropic.models.beta.agents.BetaManagedAgentsMcpToolsetParams;
import com.anthropic.models.beta.agents.BetaManagedAgentsUrlMcpServerParams;
```